A workspace administrator at a travel agency wants a single setting that keeps everyone's day-to-day work on a smaller set of models, without configuring each role one at a time.

Claude Enterprise has an admin setting for this called Efficient mode. Anthropic introduced it with the unified Claude experience, the merger of Claude chat and Claude Cowork that became generally available for Claude Enterprise on October 23, 2026. With Efficient mode on, the unified Claude experience stays on Sonnet and Haiku models. It exists to help admins manage usage, because pricing is usage-based and agentic work can use more tokens than a quick chat depending on the task. It is one of four usage controls, alongside model entitlements, spend limits, and pooled group budgets.